`xhigh` and `max` effort make Claude Sonnet 5.5 especially thorough. After completing a task, the model can start its own rounds of review and verification, sometimes using subagents if the harness provides them. It can also make related fixes that it noticed along the way. This takes more time and tokens, so routine work should run at `high` effort or below, where the behavior is rare.